Renée administers Claude for a marketing agency and plans to disable a model in the claude.ai admin console at noon. She wants to warn staff about what they will see in Claude Code, and when.

Claude Code shows a substitution notice of this form, naming the model it uses instead:

```text
Model "claude-opus-4-8" is restricted by your organization's settings. Using claude-sonnet-4-6 instead.
```

The notice appears at startup when the restricted model was named in the `--model` flag, the `ANTHROPIC_MODEL` variable, or the `model` setting. It can also appear mid-session, after an admin disables in the console the model that a session is running on. Renée's announcement should therefore cover both groups: people launching Claude Code after noon with that model configured, and people already working on it when she makes the change.